**`ant apply` in the assistant-ui Managed Agents quickstart**

`ant apply` needs the `ant` CLI 2.0 or later:

```bash
brew install anthropics/tap/ant
ant apply agents environments
```

In the assistant-ui × Claude Managed Agents quickstart, it reads the agent from `agents/spreadsheet-analyst.md`. That file's frontmatter holds the model and tools (bash set to `always_ask`, plus the `show_chart` custom tool), and its prose is the system prompt. The sandbox comes from `environments/spreadsheet-analyst.yaml`: cloud, open networking, pandas preinstalled. The command shows the plan, creates both once approved, and records their IDs in `claude-lock.json`, which the app reads.